**Q: No deny rules, plain terminal, `bypassPermissions` mode, and `CLAUDE_CODE_EVEN_MORE_DANGEROUSLY_SKIP_PERMISSIONS` set. Claude Code still prompts for critical-path `rm`. What else in my config could do this?**

Two candidates are worth checking. The first is `permissions.blockReadsOutsideWorkingDirectories`: while it's on, the critical-path removal prompt stays. Remove it from every settings file that sets it to `true`, then restart `claude`. The second is a `PreToolUse` hook that answers `ask` for a removal, and the fix there is to change what the hook returns.

Also confirm you're on Claude Code v2.1.311 or later, which the variable requires. When it does work, `rm` and `rmdir` commands on critical paths, including `rm -rf ~`, can run without asking, so keep it in an isolated environment you can afford to lose.